**"Async multi-agent orchestration"**

Paul Chen's Claude Cookbook recipe of this name, dated June 2026 and tagged Agent Patterns, presents two asynchronous multi-agent patterns. One is a fixed team of N agents that message each other as peers through a shared hub. The other spawns async subagents dynamically. Both are reduced to their bare messaging and lifecycle mechanics, so those parts are what the recipe shows.